**Bundling an MCP server, but not a nested zip**

A plugin can ship a packaged MCP server as a `.mcpb` or `.dxt` file, but a file ending in `.zip` inside the plugin causes the upload to be refused. The outer package has its own conditions: one unencrypted ZIP without symbolic links, compressed with DEFLATE or STORE, named `.zip` or `.plugin`, and optionally holding everything in a single top-level folder. Sending the files individually is the alternative. These are upload requirements of the Plugins API for Claude Enterprise, covering both new plugins and new versions.